**Two ways to shrink context without replaying mismatched thinking**

A long-running agent on Claude Haiku 5.5 or another model with preserved thinking needs shorter requests, yet retaining turns around a client-made summary fails the Claude API's check. That is the flaw in keep-tail and background schemes. One way out is to resend no older turns at all: the request holds only the summary and the new turn, which is called simple compaction. The other is to let the API do the shortening through server-side compaction or context editing, an option open to products that can use those features.